**How to get Claude Code telemetry into Google Cloud**

These steps follow Anthropic's October 27, 2026 guidance on managing Claude Code costs on Google Cloud.

**1. Enable OpenTelemetry.** Claude Code exports OpenTelemetry (OTel) data only after telemetry has been enabled, and it can do so from developer machines or from cloud workstations. The export includes sessions, active time, lines of code, commits, pull requests, tokens and cost, split by user, team and model. At the time of the guidance, the most recent releases also split usage by skill, plugin, agent and MCP server, which shows which internal skills and plugins are being adopted.

**2. Configure it centrally if you run the gateway.** The Claude apps gateway is a self-hosted service that sits between Claude Code and Claude on Google Cloud. Set a telemetry destination on it and telemetry turns on for signed-in developers, with no machine-by-machine setup. Each export is tagged with the verified email and identity provider (IdP) groups from the developer's sign-in, rather than with values configured on the client.

**3. Add your own accounting tags.** Set this environment variable to attribute usage to a department and cost center:

```
OTEL_RESOURCE_ATTRIBUTES=department=engineering,cost_center=eng-123
```

Claude Code attaches the tags to every metric and event, so you can filter and aggregate by them in Google Cloud Monitoring, or in another tool such as Grafana or Splunk.

**4. Build a custom pipeline if you need one.** The Claude Code OTel quickstart sends telemetry straight to the Google Cloud Observability suite, including Cloud Logging and Cloud Monitoring. It also routes logs into partitioned BigQuery tables, one for each event type: API requests, tool decisions, tool results, assistant responses and completed hook executions. SQL queries come with it for spend per developer/model, tool success and latency, hook wait time, and per-turn and per-session analytics.